# Briefing: Four Limits on Zoom Mail Integration in the Zoom Plugin

The Zoom plugin is a partner-built Claude plugin for planning, building and debugging Zoom integrations, kept in Anthropic's anthropics/knowledge-work-plugins repository on GitHub. Its zoom-apps-sdk skill includes a reference file, `zmail-sdk.md`, about connecting to Zoom Mail. That file says no standalone "ZMail JS SDK" exists. Developers use the Zoom Mail REST API for server-side email operations, and the Zoom Apps SDK to build mail plugins that run inside the Zoom client.

The reference names four limitations: one on accounts, one on email format, one on plugin context and one on the HTML allowed in the mail editor.

**Account.** An integration needs a Zoom Workplace account at Pro level or higher, written "Pro+" in the reference, and that account must have Zoom Mail.

**Email format.** Messages that pass through the Zoom Mail REST API have to be RFC 2822 compliant, and they have to be base64 encoded.

**Plugin context.** The mail features of the Zoom Apps SDK, published on npm as `@zoom/appssdk`, function only in the Mail tab of the Zoom client.

**Editor HTML.** When a mail plugin places HTML into the Zoom Mail editor, that markup must comply with Tiptap specifications.

Of the four, the email format rule concerns the REST API route, while the context and HTML rules concern mail plugins built on the Zoom Apps SDK. The account requirement is stated for Zoom Mail integration in general.